# What each kind of removal takes away from Managed Agents memory

Four operations in Claude Managed Agents memory stores (beta) take something away, and each acts on a different layer. A store contains memories, and every change to a memory produces an immutable version. Versions belong to the store rather than to the memory.

**Deleting a memory** acts on one live entry. `DELETE /v1/memory_stores/{memory_store_id}/memories/{memory_id}` (Python SDK: `client.beta.memory_stores.memories.delete()`) is the tool for clearing stale or redundant memories before a store reaches its 10,000-memory limit. The deleted memory's versions are not deleted with it.

**Redacting a version** acts on one piece of history. The content is scrubbed, while the audit trail of who acted and when survives. Redaction serves compliance workflows, including removal of leaked secrets or PII and user deletion requests. In Python, where `version_id` identifies the version and `store` is its store:

```python
client.beta.memory_stores.memory_versions.redact(
    version_id,
    memory_store_id=store.id,
)
```

One version is off limits: the current head of a memory that is still live. It becomes eligible once a newer version has been written or the memory has been deleted.

**Archiving a store** takes away capabilities. After `client.beta.memory_stores.archive(store.id)`, the store accepts no writes and no new session can attach it. There is no unarchive.

**Deleting a store** takes away everything. `DELETE /v1/memory_stores/{memory_store_id}` (Python SDK: `client.beta.memory_stores.delete()`; CLI: `ant beta:memory-stores delete`) permanently removes the store together with every memory and every version.

The first two operations combine in a fixed order. Deleting a memory leaves its past content in version history, so scrubbing that content takes a redaction afterward, and the deletion is itself one of the two ways to make the former head redactable.